Wording a tool failure for Claude in C# has to happen inside the tool itself. Python and TypeScript tool runners let you read results before they're sent, but the beta runner in the Claude C# SDK has no such hook. Catch the failure in the tool body, log it there if needed, and throw an exception carrying your own text. That text reaches Claude in a `tool_result` with `is_error: true` when the exception is a `BetaToolError`.

```csharp
catch (HttpRequestException ex)
{
    // Log here to inspect the failure before Claude sees it.
    throw new BetaToolError($"Weather service unavailable: {ex.Message}");
}
```